# Decision guide: tool, sub-agent or hook in the Claude Agent SDK?

The Claude Agent SDK for Python offers three ways to extend an agent. Two questions separate them.

## Who should decide when it runs?

If the model should decide, use a **tool**. A tool appears in the model's tool list, and the model chooses whether to call it.

If it must run without the model's involvement, use a **hook**. A hook is a Python callback that the SDK fires automatically on lifecycle events such as `UserPromptSubmit`, and the model does not know that it exists. Context injection and guardrails are typical uses.

## Will the work flood the main context window?

**For a simple request, plain tools may be enough.** In the Agent SDK workshop's company-briefing demo, whose main agent runs on `claude-sonnet-4-6`, adding sub-agents might not make a simple briefing feel dramatically different.

**For a complex request, use sub-agents.** A sub-agent is a worker with an isolated context window. Comparing two companies is the kind of job where it pays off, because the main agent can spawn a researcher for each company in parallel and then synthesize the results instead of drowning in raw search output. The researchers' tool calls, exchanges and dead ends never enter the main agent's context, which holds only what they found. This is context engineering.

## What changes when you pick a sub-agent

You still write the definition, using `AgentDefinition`, but you are not the caller. Your code invokes the main agent, defined by `ClaudeAgentOptions`, with `client.query()`, and that agent's output streams to you. The main agent invokes the sub-agent through `Task(...)`, and the reply is a single message addressed to the main agent.